**How does an answer from the wage-hour-qa skill end? Does it tell me what to do next?**

It gives you options rather than a single instruction. The wage-hour-qa skill, part of the employment-legal plugin in Anthropic's claude-for-legal GitHub repository, tells Claude to close each wage-and-hour or employment answer with a next-steps decision tree, which is a short set of branches for what could happen after the answer. Claude is to build it according to the `## Outputs` section of the plugin's CLAUDE.md configuration file. The skill divides the roles in one line: "The tree is the output; the lawyer picks." Claude lays out the available paths, and the choice among them stays with the attorney reading the answer.